**Blocked actions during an Auto mode gateway test**

Suppose you test Auto mode in Claude Desktop behind an LLM gateway, and Claude's actions come back marked `Blocked`. Either the provider's verdicts were unreadable to the session, or the response stopped before they came, provided the diagnostic report's `cli-diagnostics-log.txt` has nothing beyond a `requested` line for `cli_api_auto_mode_server_check`. Search the log for `cli_stream_failed`, which points to streaming and timeouts. If it's absent, follow the steps for `server_unrecognized_result`: turn off **Server-side Auto mode checks** for now if Claude Code's built-in safety check hasn't ended, then check the gateway's reply to the client against the requirements.